Consider a writing tool whose customers already log in through Sign in with Claude (beta), and whose developer now wants those customers to pay for the Claude usage in the product. The login doesn't accomplish that, because an approved sign-in neither bills anyone nor lets the app use Claude for them. Customer-paid usage needs a different Claude Platform feature, called Linked billing.